`webhook_endpoint_id` is the only path parameter of the Claude API's Delete Organization Webhook Endpoint method. It is a string with a maximum length of 2048, and it holds the ID of the webhook endpoint to delete. The value fills the placeholder in `DELETE /v1/organizations/webhooks/{webhook_endpoint_id}`. The method is in beta and requires the header `anthropic-beta: webhooks-2026-10-07` on every request.